A project manager at a software agency worries that an AI agent handed a multi-week build would lose track of earlier decisions or give up at the first broken test. She is deciding how often her team should check in.

Anthropic's 2026 Agentic Coding Trends Report predicts that task horizons will expand from minutes to days or weeks, with agents building and testing entire applications and systems under periodic human checkpoints. On her specific worry, the report forecasts that long-running agents will handle "the messy reality of software development." It expects them to plan, iterate and refine across dozens of work sessions, adapting to discoveries, recovering from failures, and maintaining coherent state throughout complex projects. These are predictions for 2026, and the checkpoints remain part of the picture the report describes.